**Subagent-based tool discovery in MCP**

The subagent-based strategy is one way for a Model Context Protocol (MCP) host to answer a `search_tools` call in progressive discovery, the pattern that loads tool definitions on demand. A secondary model selects the tools for the task. That model is often a small and fast one, such as Claude Haiku or Gemini Flash. The strategy usually works very well, but it can be more costly than embedding-based or keyword-based solutions.